**`claude-haiku-4-5@20251001` and the other dated IDs**

`claude-haiku-4-5@20251001` is the Agent Platform ID of Claude Haiku 4.5 on Claude Models on Google Cloud (Google managed). It is one of five IDs that end in `@` plus a date, and the only one of them not marked deprecated. The four deprecated ones are:

- `claude-opus-4-5@20251101` for Claude Opus 4.5
- `claude-opus-4-1@20250805` for Claude Opus 4.1
- `claude-opus-4@20250514` for Claude Opus 4
- `claude-sonnet-4@20250514` for Claude Sonnet 4